**How to answer an MCP elicitation in a Managed Agents session on Amazon Bedrock (beta)**

An MCP elicitation shows up in a session as an `agent.mcp_elicitation` event that waits for an answer. You reply through Send Events (`POST /anthropic/v1/sessions/{session_id}/events`) with a `user.mcp_elicitation_response` event.

1. **Report the return from the link.** The person signing in at the link does not finish the consent. The browser then comes back to your application, which reports that return on a route defined by AWS, using the credentials of whoever is signed in to your application in that browser.

2. **Pick the answer.** Use `accept` once that step is done, or in the other cases that `accept` lists. Use `decline` when the person says no, and `cancel` when the person leaves without making a choice.

3. **Send it as the session's creator.** Your application has to be signed in as the person who created the session.

```json
{
  "events": [
    {
      "type": "user.mcp_elicitation_response",
      "mcp_elicitation_id": "sevt_...",
      "response": {"type": "accept"}
    }
  ]
}
```

The `mcp_elicitation_id` begins with `sevt_` and has 1 to 128 characters. An id matching no such event in the session gives a 400 error, with `error.details.error_code` set to `mcp_elicitation_not_found` when details are present.

4. **Keep the request narrow.** Only further elicitation responses and `user.interrupt` events may share it. Any other type gives a 400 error, as does a service without MCP elicitation support. Events apply in order, so an `accept` followed by an interrupt that reaches the thread produces no tool call.

Amazon Bedrock may send `accept` itself, as the person, after step 1. Sending yours anyway is safe, since a second answer has no effect. No answer, interrupt, archive or delete disables the link or withdraws a consent.